Notability Learn, the Claude-powered study layer of the Notability note-taking app, has seen user reports of problem content fall steadily since its early releases, from 33 per 10,000 questions to roughly 18. That is a drop of about 45%, achieved as Notability upgraded to newer Claude models. Senior Engineer Matt Todd said, "This is a good keystone indicator that user experience is improving with each new model."